# Questions and answers on Claude Code 2.0.28 through 2.0.41

**Can a stop hook be written as a prompt?**
Yes. Prompt-based stop hooks were added in Claude Code 2.0.30 (October 30, 2025).

**Can I pick the model that evaluates such a hook?**
Version 2.0.41 (November 14, 2025) added a `model` parameter to prompt-based stop hooks for specifying a custom model for the evaluation.

**Is that the same as the model a subagent uses?**
No, these are separate features. Version 2.0.28 (October 27, 2025) let Claude dynamically choose the model for its subagents, the agents it delegates work to. That release also let Claude choose to resume subagents.

**When did plan mode get its own subagent?**
The Plan subagent was introduced in version 2.0.28.

**Which SDK flag sets a budget in US dollars?**
That flag is `--max-budget-usd`, and it was also part of 2.0.28.

**My script leaves SDK mode sitting idle. What ends it?**
The `CLAUDE_CODE_EXIT_AFTER_STOP_DELAY` environment variable, added in version 2.0.35 (November 6, 2025), exits SDK mode automatically once a specified idle duration has passed. It is useful for scripts and automated workflows.

**I read that output styles were deprecated. Is that right?**
They were deprecated for five days. Version 2.0.30 announced the deprecation and suggested `--system-prompt-file`, `--system-prompt`, `--append-system-prompt`, CLAUDE.md or plugins in their place. On November 4, 2025, version 2.0.32 un-deprecated them because of community feedback.